An event planner sees one large total in her sales pipeline and a smaller one in her accounting software. She asks which of the two counts as revenue in the report for her business partner.

The report-builder skill in Anthropic's small-business plugin settles it in favor of the accounting figure. In its guidance on HubSpot, the skill warns that CRM deal values are forecasts. When a report mixes CRM data and accounting data, revenue always comes from the books.

There is a second instruction for the same case: say which source each number came from. In the planner's report, the revenue line would be drawn from her ledger and identified that way, while pipeline figures such as deal counts by stage would be identified as coming from HubSpot.